**What Anthropic did about a review case**

Three kinds of action describe what Anthropic did on flagged traffic or as a result of a review case in the Claude platform's beta Compliance API: `BetaComplianceReviewRefusalAction`, `BetaComplianceReviewWarningLetterAction` and `BetaComplianceReviewOrganizationBannedAction`. The set of three is not fixed. More types can be added, so code that reads these actions should not fail on an unfamiliar one. The type that covers all of them is `BetaComplianceReviewCaseAction`.